In the beta MCP connector, `authorization_token` carries the OAuth Bearer token for a Model Context Protocol (MCP) server that requires authentication. It is a string, and it sits inside that particular server's entry in the `mcp_servers` array of a Claude Messages API request. The field is optional, so an entry for a server with no such requirement can leave it out.

```json
{
  "type": "url",
  "url": "https://example-server.modelcontextprotocol.io/sse",
  "name": "example-mcp",
  "authorization_token": "YOUR_TOKEN"
}
```